Only the storefront's load balancer may reach the agent API at a furniture-configurator company, under a network policy that the team wrote itself. They want that rule to survive the addition of an outbound proxy.

On Kubernetes, enabling the egress gateway of self-hosted Claude Managed Agents normally adds a policy that admits every source on API port 8400. To keep your own limit, add this to `cma-server-values.yaml` when turning on the server's side:

```yaml
egressGateway:
  ownAPIPortPolicy: true
```

The team's policies must then allow these sources on port 8400:

* Clients or the load balancer
* Sandboxes and the dispatcher in the `cma` namespace
* Pods labeled `anthropic.com/role: environment` in the `cma-server` namespace

With this setting, any Prometheus scraper on metrics port 9464 is allowed through the team's own policies instead of through `scraper.namespace`.